# Incident review (illustrative): a fallback that dropped server errors

**Background.** A support chat service called Claude Opus 5.5 on the Claude API through the Python SDK with `speed="fast"`, which turns on fast mode for higher output speed. To avoid waiting for fast mode capacity, the team set `max_retries` to `0`, caught the rate limit error, and repeated the call without `speed`.

```python
try:
    message = client.with_options(max_retries=0).messages.create(**params)
except anthropic.RateLimitError:
    del params["speed"]
    message = client.with_options(max_retries=0).messages.create(**params)
```

**Finding 1: users saw transient failures.** Zero retries switches off the SDK's retries for overloaded and internal server errors as well as for rate limits. Nothing in the handler resent those requests.

**Finding 2: fallback calls missed the prompt cache.** This is expected behavior. Fast and standard requests do not share cached prefixes, so each drop from fast to standard speed is a cache miss.

**Corrective actions.**

- On `anthropic.RateLimitError`, delete `params["speed"]` and retry only if its value was `"fast"`. Otherwise re-raise, since there is no slower speed to fall back to.
- On `anthropic.APIConnectionError`, or `anthropic.APIStatusError` with `status_code` of 500 or higher, resend within a fixed budget such as `max_attempts=3`.
- Let status errors under 500 propagate.

**Note for another platform.** On Claude in Microsoft Foundry, removing a parameter would not change the speed, because the deployment determines it. The fallback there targets a deployment of the standard model, for example `claude-opus-5-5` in place of `claude-opus-5-5-fast`.